A portfolio manager at an advisory firm wants to look over one family's investments. The return figures live in one system, while the positions and their purchase records live with the institution that holds the assets.

The `portfolio-rebalance-review` skill, part of the Claude for Financial Advisors plugin for Claude Cowork, runs a portfolio review for a client or a household and reads from both places. Performance is pulled from the connected portfolio platform, which can be Orion Connect, Addepar or Envestnet/Tamarac. Holdings and tax lots, the individual purchase records behind a position, come from the custodian, the institution holding the accounts. Claude organizes and presents the review. Whether to rebalance remains the advisor's judgment and recommendation, and the plugin is for financial professional use only.